**Decision Guide: Which Analysis Should You Ask Claude For?**

Making sense of a dataset is one of three uses named when Claude Academy calls Claude a thinking partner for big ambitions; the other two are working through a problem and pressure-testing a draft, all in conversation. Claude Academy lists three data tasks to try. Choose among them by the data you hold and the decision in front of you.

| What you have | What Claude does | What you come away with |
|---|---|---|
| Campaign performance data | Identifies the best and worst performing channels | Specific recommendations for reallocating budget next quarter |
| Fundraising results from email, events, direct mail, social media, and other channels | Identifies the investments with the highest return | A way to optimize resource allocation for maximum fundraising impact |
| User feedback | Finds recurring themes and pain points | Meaningful patterns separated from noise |

**If the question is where next quarter's budget should move,** pick the task called "Analyze campaign performance." It looks at both ends of the ranking, the strongest channels and the weakest, before recommending changes.

**If the question is which donor channel repays its cost best,** pick "Analyze fundraising performance." It compares channels as different as a mailed appeal and a live event.

**If the question is what people keep running into,** pick "Analyze patterns in user feedback." Here the output is a set of themes and pain points, not a comparison of channels.

The first two tasks both end in advice about allocating resources. The third helps you tell which complaints recur and which are noise.